**How does Claude become more than a search box for a business, according to TAMKO?**

David Humphreys, CEO of roofing manufacturer TAMKO Building Products, tied that shift to three steps in his advice to other CEOs: train people, build their trust, and teach Claude the specifics of your business. In his view, that is the point when Claude "stops being a lookup tool and starts telling you how to run." He placed these steps after others he recommended, including putting dedicated people on AI, connecting data first and aiming AI at a company's most important problems.